The head of a law department, Siobhan, circulated a generic handout about AI that she borrowed from another faculty. Her staff complained that it said nothing about their subject, their teaching methods, or their exams. She wants the department to work out its own answer together.

The Claude Academy course Teaching AI Fluency prepares educators for that work. It teaches them to analyze AI's impact on curriculum, pedagogy, and assessment in their own discipline. It also teaches them to create discipline-specific applications of the 4Ds, the competencies of the 4D AI Fluency Framework, in collaboration with colleagues. Siobhan and her lecturers can take the course, examine how AI affects what and how they teach and assess in law, and then build their version of the 4Ds as a group to replace the borrowed handout.